Timing a single Claude API request, or sizing a change from logs, tells a developer how many seconds a change saves, but it leaves quality untested. A change that has been measured only this way owes one appearance on the eval. It can make that appearance as part of a combination (several changes enabled together) or during the step where each kept change is taken out once. A measured latency search accepts these inexpensive measurements under its rule of using the cheapest route that can see the change.